**`mountPath`, `MountPath`, and `mount_path`: one directory, one owner**

`mountPath` in Java and PHP, `MountPath` in C# and Go, and `mount_path` otherwise all name the directory where a memory store appears in the sandbox, for example `/mnt/memory/user-preferences`. In a self-hosted Claude Managed Agents environment (beta), your worker manages that directory from start to finish. It creates the directory at the moment it claims a session and removes it once it has finished with that session.